**Troubleshooting: a Managed Agents session ran in an unexpected geography**

*Applies to:* Claude Managed Agents on the Claude API and on Claude Platform on AWS.

*Symptom:* You expected an agent's model requests to run on US-only infrastructure, but you are unsure that they did.

*Background:* Inference geo is the geography where model inference runs, set by `inference_geo` to `"us"` or `"global"`. Workspace geo is a separate, independent setting for where data is stored at rest and where endpoint processing occurs.

**Check 1: Is the agent pinned?** Look for `inference_geo` in the agent's model configuration. That is where Managed Agents takes its geographic pin. If the field is absent, the agent uses whatever default inference geo the workspace has, so a workspace defaulting to `"global"` gives the agent global routing.

**Check 2: Did the session override the pin?** A value supplied at session creation replaces the agent's pin for that session. Review the code that creates sessions as well as the agent definition.

**Check 3: Are you confusing the two geos?** On Claude Platform on AWS, you cannot configure workspace geo, and Managed Agents sessions run with workspace geo `"us"`. That fixed value concerns storage and endpoint processing. Inference location is governed by the inference geo setting.

**Check 4: What does usage show?** The Usage and Cost Analytics API tracks usage and costs by inference geo, which lets you see how consumption divides between `"us"` and `"global"`.

*Fix:* Pin `inference_geo` to `"us"` in the agent's model configuration and remove any session override that sets another value.